**Q: What's in lesson 1 of "AI Fluency for Creative Work"?**

The first lesson of this Claude Academy course is titled "Welcome to AI Fluency for Creative Work," and it includes a 5-minute video that frames the moment creators are in and sets the course's central stance. The lesson has three goals. By the end, you should understand who the course is for and what it will and won't do. You should recognize its central stance, which is to begin without AI and let analysis determine whether and how to opt in. You should also be able to name the concerns that the course is designed to help you navigate.